**Q: We're thinking about rolling out Claude Code and I dread long setup projects. How long did it take Mintlify's engineers to get going, and what did they do with it?**

Mintlify's engineers installed Claude Code and started using it the same day, with no implementation work, according to Anthropic's case study of the developer documentation platform. They applied it to daily development: implementing features, refactoring legacy code, debugging complex issues and writing tests. It proved particularly valuable for framework migrations and for helping engineers understand unfamiliar parts of the codebase. The case study gives one concrete timing: a refactor of an authentication system, estimated at 3-4 days of work, was completed in 6 hours.